Imagine a background job that serves customer A but still holds the user profile ID of customer B from its previous task. Both have linked their Claude organizations to your app through Linked billing (Claude Platform OAuth, beta), and the job bills its Claude API request to the customer. Anthropic charges B's organization for A's work, and no error tells you. The value at fault is the one in the `anthropic-user-profile-id` header, so confirm for each request that this ID matches the customer you mean to charge.